**Q: My plan is to have a request "unlock" extra resources for the rest of that client's connection, so later listings show more. Is that okay in MCP?**

That design breaks the Model Context Protocol (MCP) 2026-07-28 specification. A server that declares the `resources` capability MUST answer `resources/list` requests with the set of resources currently available to the requesting client, and that set MUST NOT vary per-connection or as a side effect of other requests on the connection.

Some flexibility remains. The set MAY be empty, and it MAY change over time. It MAY also vary by the authorization presented on the request, because credentials are per-request input. What you cannot do is make the listing depend on which connection it arrives on or on what was sent earlier over that connection.